While searching for his bike shop's name, Gareth found a result pointing to a Claude conversation he had shared months earlier about rough pricing ideas. He wants it gone.

The result leads to a public link, the chat snapshot available on Free, Pro, Max, and Ultra plans. His first move is to turn off sharing for that chat. He can open the Share menu and set it to Private, or go through Settings > Privacy > Shared chats. The link stops working immediately, so nobody can click through from the result and read the conversation.

The listing itself may linger. Search engines drop dead and noindexed pages (pages marked not to appear in results) on their own recrawl schedule, which can take some time. Seeing the entry the next day doesn't mean the link still opens.